**Requiring two people on every file while Claude comments**

Suppose every change should need approval from two people, with the author allowed to count as one, and Claude leaving comments. In Claude Approvals, one rule in `.claude/approvals.yml` expresses this. The catch-all pattern `"**"` under `paths` reaches all files, `seats: 2` sets the number of people, and `claude: comments` sets Claude's role inside the `verdict` map:

```yaml
rules:
  - purpose: "A change takes two people."
    paths: ["**"]
    verdict: { claude: comments, seats: 2 }
```